Preparing for a customer conversation is one of several sales tasks that a Claude marketplace listing assigns to a single connector. The others are researching accounts, finding the decision makers, analyzing buying signals, mapping corporate hierarchies, uncovering insights about industries and competitors, and monitoring business changes. All seven tasks appear as uses of the D&B Hoovers connector for Claude.